**Why the Linear bridge signs its routes**

The Linear × Claude Managed Agents quickstart (`managed-agents/linear` in anthropics/claude-quickstarts) is a bridge that turns a Linear @mention into a Claude session and posts the answer back as a comment. To know where the answer goes, it reads two keys from the session's `metadata`: `linear_session_id` and `linear_org_id`.

Those keys give an address. They do not prove that the bridge created the session. Any holder of credentials for the same Anthropic workspace can start a session on the same agent and fill in both keys however they like. A handler that believed them would publish that person's text in a Linear issue using the bridge's own token. Comparing `session.agent.id` and `session.environment_id` is worth doing as a first filter, but it settles nothing, since agent IDs are not secrets.

The proof is a third key, `linear_route_sig`, which `src/agent.ts` stores at kickoff. It is an HMAC (a keyed hash) over the Claude session ID, the Linear session ID and the organization ID. Its key is a secret derived from `LINEAR_CLIENT_SECRET`, which never leaves the bridge. Before posting anything, `src/managed-agents-webhook.ts` recomputes the value and compares the two in constant time.

The Claude session ID is in the signed text deliberately. The people able to forge metadata can also read it, so a signature covering only the route could be lifted from one session and pasted onto another.

A valid signature also works only once. Anyone with workspace credentials can send a signed session a further message, and the next idle would carry their text into the issue. The bridge therefore deletes `linear_route_sig` once it has delivered or has decided it never will, and it refuses later idles. After a retryable failure the key stays, so the retry can still verify.